A freelance web developer approves Claude Code's file edits from a chat app on his phone while he commutes. One morning he leaves right after opening a new client project, nothing arrives on the phone, and later he finds the terminal waiting on a question about trusting the project.

His chat bridge isn't broken. It is a Claude Code channel, an MCP server that connects outside systems to a session, and it uses permission relay to forward approval prompts. Relay covers tool-use approvals such as `Bash`, `Write`, and `Edit`. Project trust dialogs and MCP server consent dialogs don't relay; they appear only in the local terminal. He needs to answer those at the keyboard before he walks away.

Channels are a research preview feature, and Team and Enterprise organizations must enable them explicitly.